Function Health's listing on the Claude marketplace names the areas that Function's lab tests cover. In the listing's words, members can "Test your heart, hormones, thyroid, liver, kidneys, toxins, nutrients, inflammation, autoimmunity, immunity and more." That sentence names ten areas, and its closing "and more" shows that the list is not presented as complete. Function members can securely view their lab test results through the listing's offering, which can be added to Claude.